**Q: With Claude prompt caching, I figured editing earlier content mid-conversation costs me a cache miss at worst. But I got a 400 after updating my documents and sending thinking blocks back. Why?**

Invalidating the cache is not the only possible result. On Claude models with preserved thinking, a Messages API request that edits earlier content can get a 400 error when it sends thinking blocks back. Rewriting a knowledge base block in the system prompt partway through a chat is that kind of edit. During a conversation on those models, leave earlier content unchanged and send the change in a new message. For your case, put the updated documents in a new message appended to the conversation.